Every night, a script at a hotel group pulls Security posture activities from Anthropic's Compliance API and writes them to the same table as firewall and login events. The developer invented column names for them (`who`, `when`, `kind`), and now each saved search needs a special case for Anthropic rows.

An existing standard removes the need for invented names. The Open Cybersecurity Schema Framework (OCSF) is an open schema for security events, and Anthropic documents how Security posture activities map to OCSF classes and attributes, using OCSF 1.6.0. For instance, an `org_security_control_attestation_updated` activity maps to the Entity Management class (3004), and an activity's `id` becomes `metadata.uid`.

The developer applies this mapping in the hotel group's own pipeline, and its position matters: it runs after the activities are read and before they are stored. The script therefore gains a middle step: read, map to OCSF, then write.